A security analyst was told her claude.ai account had been enrolled in one of the verification programs. She is in the middle of a terminal session and wants to confirm it without asking around.

Claude Code 2.1.335 added a slash command that answers the question:

```
/access
```

Typing `/access` shows the verification programs that the claude.ai account is in. The Cyber Verification Program is one example of such a program. The command is described as a way to view these programs, so she uses it to check her account's status. If the Cyber Verification Program appears in what `/access` shows, her account is in it. She needs version 2.1.335 or later, since the command arrived in that release.